Quote-first grounding is the technique suggested for Claude tasks that involve long documents, those of more than 20k tokens. The prompt asks Claude to extract word-for-word quotes before it performs the task itself. Working from those passages grounds the response in the actual text, which reduces hallucinations, the statements that are factually incorrect or inconsistent with the context. It lowers the risk without removing it, so critical details should still be validated.